Rania Venter coordinates shifts at a hospital pharmacy. She understands a trend far faster when she can see it than when she reads three paragraphs about it, and she wondered whether the assistant she chats with could draw things inside the conversation. On March 12, 2026, Anthropic announced that Claude can create interactive charts, diagrams and other visualizations in-line in its chat responses. The capability came to Claude's chat conversations as a beta. For Rania, this means a visual can appear within Claude's reply itself, as part of the answer. Claude may decide to build one unprompted, or she can ask for it with a request such as "draw this as a diagram."